Grace administers an internal expense tool and added it to Claude as a custom connector named "Claude Expenses." The developer's small inline PNG is correctly formatted, yet the emblem never shows for the tool's MCP App, the interactive interface it opens in a conversation.

Two conditions beyond the image itself decide whether Claude shows a declared MCP App icon:

* **Connector**: it has a Verified listing, or it's a custom connector whose address matches no directory listing.
* **Names**: the tool's title, and a custom connector's name, leave out Claude's name and Anthropic's name.

Grace's connector has an address that matches no directory listing, so it passes the first condition. It fails the second. She renames it "Team Expenses" and asks the developer to confirm that the tool's title mentions neither Claude nor Anthropic. Declared icons also aren't available in every organization or conversation.